**Telling a cancelled run from a crashed one**

Priya maintains an internal code-review bot written with the TypeScript Agent SDK (`@anthropic-ai/claude-agent-sdk`). Her error handler needs to treat a run that was deliberately stopped differently from one where the underlying process died, and she has been searching the typings for a class for each kind of failure.

She will find just one. `AbortError` is the custom error class for abort operations, and it is the only error class in the SDK's typed API:

```typescript
class AbortError extends Error {}
```

Other failures, such as the Claude Code process exiting or failing to launch, reject the message iteration with errors that carry no SDK class to match on. Priya can match aborts by class, but the remaining failures are identified by their message text. The Agent SDK's troubleshooting guide keys those errors by message and gives the cause and fix for each.